**Q: I'd prefer never to copy a token or private key onto my laptop. Can Anthropic's MCP tunnel Helm chart be installed that way?**

Yes. Choose programmatic access, which is the recommended way for the chart to authenticate to the Tunnels API. The chart's setup component exchanges the cluster's projected ServiceAccount token through Workload Identity Federation. Once authenticated, it fetches the tunnel token, generates a certificate authority (CA) and a server certificate, registers the CA with Anthropic, and stores everything in a Kubernetes Secret. No secrets pass through your hands.

Your part is to create a federation rule whose scope is `workspace:manage_tunnels`. Keep in mind that MCP tunnels on Claude Platform are a research preview that requires requesting access.